A journalist covering regional commerce asks why a fast-growing delivery and mobility company would put an AI advisor in front of its sellers, and she wants the reason in an employee's own words. Chris Collard, Product Manager at Grab, gives it in Anthropic's case study on Grab's Claude-powered Merchant AI Assistant: "One of our challenges stems from our rapid growth and extensive merchant network across Southeast Asia. We identified a crucial need: providing consistent, high-quality support to our merchant partners at scale." In Collard's account the pressure came from two places, the speed of Grab's growth and the breadth of its merchant network. The need that followed was support that stayed consistent and high in quality even when delivered to a very large number of merchant partners.